**Reference material that loads only when it matters**

Some knowledge is useful to an agent only for certain tasks, such as a code review checklist. In the Claude Agent SDK, material that should load when relevant belongs in Skills, not in CLAUDE.md, which loads every session. Configuration combines `settingSources` with the `skills` option, which accepts `"all"`, a list of skill names, or `[]` to disable all. The SDK has no programmatic API for registering skills, so each one must exist as a file. In TypeScript:

```typescript
options: {
  settingSources: ["user", "project"],
  skills: "all"
}
```